Multi-turn code that modifies past messages, for example by rewording an old user turn before the next call, needs review before it targets Claude Opus 5.6. If the request also passes thinking blocks back, the Messages API can reject it with a 400 error. Thinking blocks are the `thinking` content blocks that the model returns in its responses. Whenever they're included in the conversation history sent to `claude-opus-5-6`, keep the earlier turns as they were.